**When GC AI compared models, where did it see the biggest gap?**

In contract analysis and clause interpretation. GC AI, a platform for in-house legal teams that uses Claude Sonnet as its primary model and Claude Opus for more complex reasoning, tests leading models on real legal tasks, and its team found the strongest differences in those two areas. Co-founder and CEO Cecilia Ziniti described the result in Anthropic's case study: "When identifying nuanced obligations or deviations from standard terms in agreements, Claude was more consistent in both spotting the issue and clearly explaining the reasoning behind it." This is GC AI's finding from its own evaluations.